**How to stream a request and read a plain or typed result (Claude Java SDK)**

1. Add the streaming imports:

```java
import com.anthropic.core.http.StreamResponse;
import com.anthropic.helpers.MessageAccumulator;
import com.anthropic.models.messages.Message;
import com.anthropic.models.messages.RawMessageStreamEvent;
```

2. Build the request as a `MessageCreateParams`. This one targets `claude-opus-5-6`, allows up to 64000 tokens and holds a single user message:

```java
MessageCreateParams params = MessageCreateParams.builder()
    .model("claude-opus-5-6")
    .maxTokens(64000L)
    .addUserMessage("Write a haiku")
    .build();
```

3. Create an accumulator, the helper that collects streaming events into a final message. Then pass the parameters to `client.messages().createStreaming(params)` on your SDK client. What comes back is a `StreamResponse<RawMessageStreamEvent>`; declare it in try-with-resources and obtain the events from its `stream()` method:

```java
MessageAccumulator accumulator = MessageAccumulator.create();
try (StreamResponse<RawMessageStreamEvent> streamResponse = client.messages().createStreaming(params)) {
    streamResponse.stream()
        .peek(accumulator::accumulate)
        .flatMap(event -> event.contentBlockDelta().stream())
        .flatMap(deltaEvent -> deltaEvent.delta().text().stream())
        .forEach(textDelta -> System.out.print(textDelta.text()));
}
```

4. With the stream consumed, read the result. For the haiku request, the call without arguments is enough:

```java
Message message = accumulator.message();
```

5. A request that uses structured output, where the response maps to a Java class, ends differently. Give the accumulator that class. For a class named `BookList`, the expression `accumulator.message(BookList.class)` gives the typed message. The haiku request above has no such class, so this last step applies only to structured output requests.